The Meeting Request Extractor's JSON Schema, in the Claude Agent SDK email agent demo, defines what Claude returns to this TypeScript listener through `context.callAgent`. It has one boolean, six strings and one array of strings. Only `isMeetingRequest` appears in `required`, so every other field may be missing from the result.

```typescript
schema: {
  type: "object",
  properties: {
    isMeetingRequest: { type: "boolean" },
    title: { type: "string" },
    date: { type: "string" },
    time: { type: "string" },
    duration: { type: "string" },
    location: { type: "string" },
    attendees: {
      type: "array",
      items: { type: "string" }
    },
    agenda: { type: "string" }
  },
  required: ["isMeetingRequest"]
}
```